`error.details.error_code` is the place in the response body where the Claude API's beta Remove User endpoint (`DELETE /v1/organizations/users/{user_id}`) reports its own error codes. Four codes can appear there: `cannot_remove_last_member` (HTTP 400), `api_key_requester_unconfirmed` (HTTP 403), `sandbox_egress_restricted` (HTTP 403) and `concurrent_membership_change` (HTTP 409). These are not the only possible failures, since any method, this one included, can also return the general HTTP errors.